**Our team has both an OAuth app and a Video SDK app in Zoom Marketplace. I assume each RTMS deployment should stick to one set of credentials. Is that the advice?**

That is the advice. The RTMS environment-variable reference in the partner-built Zoom plugin for Claude (anthropics/knowledge-work-plugins) says: "Choose one credential mode per deployment: OAuth or Video SDK credentials." A deployment in OAuth mode uses `ZOOM_CLIENT_ID` and `ZOOM_CLIENT_SECRET`, which serve Meetings/Webinars mode. A deployment in Video SDK RTMS mode uses `ZOOM_VIDEO_SDK_KEY` and `ZOOM_VIDEO_SDK_SECRET` instead. Pick whichever mode fits that particular Zoom RTMS deployment.